Last week, nursery manager Siobhan sent her staff a link to a Claude conversation about the spring planting calendar. She has since revised the dates in that conversation, yet staff still see the old version. Once the season ends, she wants the link to stop working.

A shared chat from a classic Claude project on a Team or Enterprise plan is a snapshot, and messages sent after sharing stay private by default. To include her revisions, Siobhan opens the chat's "Share" menu and clicks "Update" next to "New messages since last shared". The new messages then become part of the shared snapshot. To unshare the chat later, she goes to the "Share" menu, clicks the visibility dropdown, and changes the chat from "Shared" to "Private", which disables the direct link.